**Q: Skeleton for a Managed Agents read loop in Python? Order of operations especially.**

Open the session's event stream first, and only then send the user message. After that, loop over the events and branch on `event.type`. This applies to Claude Managed Agents, which is in beta with the header `managed-agents-2026-04-01`. The `client` below is `Anthropic()`, and `session_id` is your session's `sesn_...` ID:

```python
with client.beta.sessions.events.stream(session_id) as stream:
    client.beta.sessions.events.send(
        session_id,
        events=[{"type": "user.message",
                 "content": [{"type": "text", "text": "Deploy main to staging."}]}],
    )
    for event in stream:
        match event.type:
            case "session.status_idle":
                if event.stop_reason.type != "requires_action":
                    break
            case "session.status_terminated":
                break
```

Add cases for `agent.message` (the agent's replies) and `agent.custom_tool_use` (calls to your own tools). The send belongs inside the `with` block, ahead of the `for` loop.